**The Daily brief Slack app**

The Slack app for Anthropic's Daily brief quickstart is created from a link that URL-encodes `slack/manifest.yaml`, followed by Install to Workspace. The manifest requests two bot scopes, `channels:history` and `chat:write`. Setup needs the app's Bot User OAuth Token, which begins `xoxb-...` and is copied from OAuth & Permissions. The user then invites the bot into every channel it should read and into the channel where it should post. Those invitations are the only access the bot has.

```
/invite @Daily brief
```